**How to abort a Ruby agent job at the first tool error**

By default, the beta tool runner in Anthropic's Ruby SDK hands a tool's error to Claude and keeps going. A nightly report job may need to stop instead. These steps do that on `claude-opus-5-6`, where `FetchSales` is a tool class that the application defines.

1. Step the runner with `next_message`. No hook returns the tool results, but by the time the call returns, the runner has executed the turn's tools and appended their results.
2. Read `runner.params[:messages].last`, and check that it is a user-role message with array content.
3. Raise on any `:tool_result` block flagged `:is_error`. The next request, which would carry the result to Claude, has not gone out yet.
4. Leave the loop when the stop reason is anything other than `:tool_use`.

```ruby
client = Anthropic::Client.new
runner = client.beta.messages.tool_runner(
  model: Anthropic::Model::CLAUDE_OPUS_5_6,
  max_tokens: 1024,
  tools: [FetchSales.new],
  messages: [{role: "user", content: "Summarize yesterday's sales."}]
)

loop do
  message = runner.next_message
  break unless message

  last = runner.params[:messages].last
  if last && last[:role] == :user && last[:content].is_a?(Array)
    last[:content].each do |block|
      if block[:type] == :tool_result && block[:is_error]
        raise "Tool failed: #{block[:content]}"
      end
    end
  end

  puts message.content
  break if message.stop_reason != :tool_use
end
```

Replacing the `raise` with a log call records the failure and leaves Claude to handle it.

The technique does not port directly. In PHP, results are not currently exposed before they are appended, and an exception from a tool's `run` closure goes to Claude automatically with `is_error: true`. PHP code uses the manual `pushMessages()` pattern to inspect or replace that content. In Java, interception is not currently supported: the runner converts any exception from a tool's function into an `is_error: true` result, and a function controls the wording by catching the exception and returning its own content.